**Tempted to tidy my stored history by moving a late search result next to the call that requested it. Any harm in merging the two assistant responses?**

Don't merge them. Suppose Claude called `web_search` directly, in parallel with one of your own tools, and the Messages API left the search waiting. After you send your `tool_result` blocks, the API runs the search, and its result block is the first item in the next response's `content`. The call and its result therefore live in different responses.

On later requests, `messages` should keep three separate entries in this order: the first response, your `tool_result` user message, then the next response. The result is already linked to its call, because its `tool_use_id` holds the call's `id`.